### Custom tool policies and asynchronous tools for Managed Agents in PHP

Setting a permission policy on a custom tool in Claude Managed Agents became possible from PHP on 2026-12-09, when Anthropic PHP SDK 1.19.0 added the `permission_policy` field to custom tools. Sessions and deployments in Managed Agents received an `async_tools` field in that release too. Tool results also started carrying `status`, a `wait_20261101` tool appeared, and `capabilities` gained an `async_tools` entry. Those last three additions came with the feature named async tools.